An events agency's administrator wants Claude to email vendors, book and cancel meetings, and message colleagues during unattended jobs, with an automatic review replacing the confirmation click.

In Claude Desktop's local Microsoft 365 connector, Auto mode's safety classifier can decide on sends and calendar changes. She lists each wanted tool by exact name in the connector's entry, and only the tools she wants this for:

```json
{
  "toolPolicy": {
    "outlook_send_mail": "allow",
    "outlook_create_event": "allow",
    "outlook_delete_event": "allow",
    "teams_send_chat_message": "allow"
  }
}
```

For send tools (here all but `outlook_delete_event`) in Claude Desktop 18.57950.1 or later, the `allow` counts only from device management, a bootstrap server that it names, or the Enterprise Admin Console. Tasks offer Auto mode only if `autoModeEnabled` is `true`. In tasks in Manual or Accept edits mode and in every Chat conversation, these calls run with no prompt and no classifier check.